**Q: Is there a real example of Claude Duet noticing something on its own, without being told?**

Yes. Anthropic's article introducing Claude Duet, its proactive agent app designed around Claude Opus 5.5, describes an early-access tester named Mya. She had an upcoming call with a potential client. Claude Duet spotted the call on her calendar and put together a brief for it. It also saw that the call was scheduled right before her flight, and it offered to move the call. Mya had missed the conflict herself. "I didn't realize that it was right before my flight," she said. "I love that proactivity." The account is one tester's experience as reported by Anthropic.